**Describing a Java tool and its parameters with annotations**

In the Claude Java SDK's beta tool runner, which executes tools automatically, descriptions live on a class that models the tool's input. The sentence explaining the whole tool goes in `@JsonClassDescription`, and every public field gets its own explanation through `@JsonPropertyDescription`. That class is then joined to the function to execute upon Claude's call, and the resulting pair is a `BetaRunnableTool`.

```java
@JsonClassDescription("Add two numbers together")
static class CalculateSum {
    @JsonPropertyDescription("First number")
    public double a;

    @JsonPropertyDescription("Second number")
    public double b;
}

BetaRunnableTool calculateSum = BetaRunnableTool.of(
    CalculateSum.class,
    input -> BetaToolResultBlockParam.Content.ofString(
        String.valueOf(input.a + input.b)));
```